Farm managers ask an agronomy assistant on Claude Opus 5 to model yields across twelve fields, which takes a custom tool a quarter of an hour. The tool knows when each field is complete, and the developer would like Claude to hear "seven of twelve" without treating the job as over.

Async tools on the Claude Messages API call this a progress update. The first result, sent in the `user` message right after the call, has `status: "running"`. Any result sent afterward for that same call is a late result. A late result that again has `status: "running"` is a progress update, and the call remains open.

So the application sends another `tool_result` block for the yield call, describes the seven finished fields, and keeps `status: "running"` on it. Dropping the status would make the block a final result and end the call.